On a busy Monday, a treasury analyst at a logistics firm needs current account balances and the latest cash flows before a morning call, and he would prefer to ask for them in a conversation instead of clicking through several screens. His company already keeps its treasury data in Atlar. The Atlar connector, listed in the Claude marketplace, fits this need because it lets Claude query his live Atlar data. The listing gives examples of what that covers: bank accounts, balances, cash flows, transactions, payments, forecasts and treasury policies. Because the data is live, a question about balances is answered from what Atlar holds at that moment. He can start from the "Add to Claude" link on the listing and then put his treasury questions to Claude directly.